**Self-test: reading a Claude Tag Bundle's GitHub access**

A Claude Tag Bundle can let Claude use GitHub repositories in the Slack locations where it is attached. The beta Claude Tag API, for Claude Enterprise organizations only, returns the Bundle's write access list in `repositories` and its read-only list in `read_only_repositories`. Suppose a read returns this:

```json
{
  "type": "bundle_repositories",
  "bundle_id": "capp_011CZkZjLP1cWxj5EtMmdgbq",
  "repositories": [],
  "read_only_repositories": []
}
```

**1. Does this response show that the Bundle has no GitHub access?**
It doesn't. A Bundle with two empty lists can still hold access that the lists leave out. Access to a personal account's repositories is one example.

**2. A script collects both lists for every Bundle. Is its output a complete audit?**
No. The output is only as complete as the lists, and the lists omit some access that a Bundle can hold. An audit has to account for that access separately.

**3. Manual changes are limited in this organization. Will the lists stay empty until the next API update?**
There is no such guarantee. People can still edit either list in claude.ai under that limit, and the later change wins.

**4. An hour later, `acme/api` appears in `repositories`. Does the platform record changes like this?**
Yes. A change to a Bundle's repositories records an event in the Claude Tag Activity Feed.